While ranking savings for a real-estate listing writer, a developer finds two numbers that disagree. One is a measured figure quoted in the claude-api skill's cost guide; the other appears on an Anthropic page fetched that morning.

The fetched page wins. Per-model Claude cost figures change with each model release, so they live on Anthropic's Pricing and Cost Optimization pages, and the skill's guide leaves most of them unstated. Wherever a fetched page differs from a measured figure that the guide quotes, the page takes precedence.

In the `/claude-api cost-optimize` workflow, fetching both pages is a required step before sizing any lever, not background reading. The developer sizes the listing writer's savings from the current pages, then treats even those estimates as directional until they are validated on the project's own workload.